A plugin author, Darnell Ramirez, copied a server entry from an application he had built and dropped it into his project's `.mcp.json`, a file listing MCP servers that give Claude extra tools. The entry looked like this in part:

```json
"type": "sdk"
```

Claude Code showed a warning and the server never appeared.

This is expected since Claude Code 2.1.274. MCP entries with `"type": "sdk"` are skipped with a warning when they appear in `.mcp.json`, settings, plugins or agent files. The reason is that these are in-process servers, and only an SDK host application can register them. Moving the entry from `.mcp.json` into a settings file, a plugin or an agent file would get the same result, so Darnell's server has to be registered by the SDK host application itself.